While inspecting her search index, a freelance developer notices that many stored recaps open with an introductory line before any real content. She wrote a regular expression to cut those lines, and it keeps missing new variations.

The Claude Cookbook guide on retrieval augmented generation (RAG), published July 2, 2024, handles this in the prompt instead. When it asks `claude-haiku-5-5` to summarize a chunk (one piece of a document), it prohibits preamble, meaning any lead-in before the summary, and names examples:

```
Avoid using any preamble whatsoever in your response. Statements such as 'here is the summary' or 'the summary is as follows' are prohibited. You should get straight into the summary itself and be concise. Every word matters.
```

The intent is a response that begins with the summary itself. That fits her case, because the guide's pipeline stores the returned text and later embeds it with the chunk.